`connection-change` is the connection event of the Zoom Meeting SDK Web Component View. Its payload carries `payload.state`, which is one of 'Connecting', 'Connected', 'Reconnecting' or 'Closed'. In the example from the Component View skill of the partner-built Zoom plugin (anthropics/knowledge-work-plugins), the handler logs the state and, when it is 'Closed', reads the cause from `payload.reason`.

```javascript
client.on('connection-change', (payload) => {
  console.log('Connection state:', payload.state);

  if (payload.state === 'Closed') {
    console.log('Reason:', payload.reason);
  }
});
```